Weeks after adding an AI assistant to the office social channel in Slack, facilities coordinator Gwen realizes it hasn't said a word there in a long time. She wonders whether something broke.

With Claude Tag, Anthropic's product for putting Claude in Slack, the quiet can be deliberate. Anthropic explained on August 13, 2026 that Claude knows when to stop paying attention, similar to how people navigate Slack. It follows a few channels closely while paying less attention to others until someone tags it in. In a channel where, message after message, Claude keeps concluding that it has nothing to add, it goes to sleep.

Gwen needs only one step to bring it back. An @-mention, a message that tags Claude directly, wakes it instantly.